`aud: 'mcp'` is the audience scope on tokens issued through QuickDesign's MCP OAuth flow, the login and consent process that a user completes when connecting QuickDesign to claude.ai as a custom connector. QuickDesign's skill documentation states that tokens scoped this way are distinct from the JWTs (JSON Web Tokens) the same user holds for regular QuickDesign CLI and web use.